**The 10-folder limit and skipped contents**

Ten is the most folders a Claude Code project can hold, counting uploaded folders and Google Drive folders together. For example, six uploaded folders and four Google Drive folders fill the allowance, while files added individually use none of it. If `node_modules` or hidden files are absent after an upload, that is expected, because folder uploads leave both out. These rules apply to folders added as context in Projects, a public beta on Pro, Max, Ultra, Team, and Enterprise plans.